Release and operations work in the AWS Agents for DevSecOps plugin for Claude Code belongs to a single agent. On the release side, that means reviewing code changes for release readiness and running automated release tests on web and API based applications. On the operations side, it means incident response and topology exploration. The agent responsible is AWS Ops Agent.